# Narrowing what Claude can do with a browser toolset

Suppose a storefront-monitoring app on the Claude Messages API declares `browser_toolset_20260801`. This is a client toolset: one `tools` entry that provides a fixed group of member tools, all executed by the app. The team wants tighter control over which members get used. Some approaches work and others are refused.

**Forcing one member does not work.** A `tool_choice` of type `tool` that names the toolset or any member returns an `invalid_request_error`. The permitted types are `auto`, `any` and `none`. Adding `strict: true` or `input_examples` to the entry produces the same error.

**Splitting the toolset does not work either.** Two entries of the same toolset in one request are rejected with an `invalid_request_error`, as is another tool named `browser`. The equivalent rule bans a tool named `computer` beside `computer_toolset_20260801`. One computer entry and one browser entry can share a request.

**Turning members off works.** The `configs` object is keyed by member name:

```json
{
  "type": "browser_toolset_20260801",
  "configs": {
    "javascript_exec": { "enabled": false }
  }
}
```

A disabled member is removed from the tools that Claude receives. The app should still handle a call that names it, and reply with an error `tool_result`.

Three limits apply to `configs`:

- A member's value accepts only `enabled` and `defer_loading`. Any other field, or a misspelled member name, is rejected.
- Members left out keep their defaults, exactly as if you had passed `{}` or restated the default.
- Disabling every member is rejected. For a request that should have no browser access, omit the entry from `tools`.